Under the heading "Tools to use", the internal-comms skill's company newsletter guide in Anthropic's anthropics/skills repository names five places for Claude to draw material from: Slack, email, calendar, documents and external press. The last item means references to articles or press the company received over the past week. Claude is asked to try these tools if it has access to them.